**Q: I administer our HubSpot account. Which fields does crm-autopilot fill in when its example logs an email to a deal?**

The log-email happy-path example of the crm-autopilot skill, part of Anthropic's small-business plugin, writes an email activity with three properties and two associations. The sample values are:

- `hs_email_subject`: Acme Q2 pricing follow-up
- `hs_email_text`: "Sarah confirmed 50 seats at USD 360/seat (USD 18K). Signed SOW coming Friday."
- `hs_timestamp`: yesterday, 4:12pm
- Associated contact: Sarah Lin
- Associated deal: Acme Q2 Expansion

The subject property holds the thread's subject, and the text property holds a short summary of the thread. The timestamp is the time of the latest message in the thread. The activity is associated with both the contact and the deal.